**Opening two write paths and hiding a password file**

A developer using the Claude Code sandbox may need commands to write build output and update a kubeconfig, while keeping the PostgreSQL password file out of their view. The build directory and the kubeconfig directory go in the list of writable paths, `allowWrite`, and the password file goes in the list of unreadable paths, `denyRead`. Both lists sit inside `sandbox.filesystem` in `settings.json`.

```json
{"sandbox": {"filesystem": {"allowWrite": ["/tmp/build", "~/.kube"], "denyRead": ["~/.pgpass"]}}}
```